"Out-of-order and repeated transitions" is the third state-ordering gap in the early reachability audit of the Claude Security plugin's attack-surface-analysis skill. It covers transition messages accepted in an order the protocol forbids, and transition messages accepted again where the required ordering permits the transition only once, which re-enters code that was supposed to run once. Repetition alone is not enough: a repeated hello, renegotiation, or re-keying is a gap only where the protocol forbids the repetition.